**Is there a way to run my Pinterest advertising from inside Claude?**

Yes. The Claude marketplace lists a plugin called Pinterest Ads by Markifact, and its purpose is to let you create, manage and report on Pinterest Ads in Claude. Those three verbs cover setting up new advertising, adjusting what already exists, and pulling reports. The plugin does this work through Markifact's Pinterest Ads MCP, the component that the listing credits with building campaigns and fetching reports. Markifact's listing also states that every change waits for your approval, so an edit to your Pinterest Ads does not go ahead until you have agreed to it.